**If I find some interesting startups through Crunchbase MCP today, do I lose them when I'm done, or can I keep them somewhere?**

You can keep them. Crunchbase MCP, Crunchbase's private market data listing in the Claude marketplace, lets you save companies to lists as you find them and return to those lists later. In Crunchbase's words, "A search today becomes a pipeline you monitor over time." Four of its tools, the named operations that it exposes to an AI tool or agent, deal with lists:

- `cb_list_create`
- `cb_list_add_entities`
- `cb_list_get`
- `cb_list_query`

All four share the `cb_list_` prefix, which makes them easy to pick out among the other Crunchbase tools.